**Why save `evaluated_at` per organization, and what has to finish before my comparison starts?**

*I inherited a half-built Compliance API job that checks stored attestation activities against Security posture results.*

Start the run only after that day's daily re-read of the Activity Feed completes. The feed can deliver late, and waiting means those late activities are already stored when you compare.

The run then gets each linked organization's `uuid` from List organizations and calls the Security posture endpoint once for each. Keep a list of organizations that return a 200, along with the `evaluated_at` from the first 200 each one gave you. That value marks your first run for the organization. One decision rule depends on it: it applies only to `completed` activities whose `created_at` is later than your first run.